After a year of fixing bugs with Claude Code, the lead developer at a property-management company wants her tenant portal to call Claude from its own code and sort repair requests with nobody at a keyboard. Claude Platform is built for this: it gives programmatic access to the same Claude models used in claude.ai and Claude Code.

She can build in one of two ways. With the Messages API, she calls the models directly and runs her own agent loop, the code that cycles between the model and its tools. With Claude Managed Agents, the loop, the tools and the sandbox are run for her. If she wants to own that machinery, the Messages API fits. If she would rather hand it over, Claude Managed Agents fits. Either way she is building on Claude Platform.